An engineering-homework platform's developer tried hurrying her Claude Opus 5.5 agent, and the dashboard's mean duration fell nicely. Most jobs still feel just as slow.

She used the Claude API elapsed-time technique: a clock like `[elapsed 252s]` appended to the newest `user` message before each request, and this sentence after the task in the first one:

```
Time matters here: do not spend time that can be avoided, and the earlier a correct result is obtained, the better.
```

A mean can be driven by one outlier. On Anthropic's internal set of 70 physics problems, a single Claude Opus 5.5 agent at `medium` effort averaged 14% less time with these changes. All of that came from one problem, where the unmodified agent ran code for about half an hour per attempt. Excluding it, average time was roughly equal either way. She should also compute the median of per-task time ratios, Anthropic's typical-task measure.